`between_tools` is a thinking `type` that has its own rule in the Claude API's server-side fallback, the retry on substitute models after a decline for policy reasons. With the `server-side-fallback-2026-07-01` beta header, suppose a `fallbacks` entry leaves out `thinking`, the request's thinking `type` is `between_tools`, and the entry's `model` doesn't support `between_tools`. The fallback attempt then uses `disabled`, provided that the model supports `disabled`.